The `computer-use-demo` project is a complete Docker-based reference implementation of Claude's computer use tool, intended for getting started. That tool lets Claude take screenshots and control the mouse and keyboard of a desktop, while the application runs every call in an environment it controls. The project is part of the `anthropics/claude-quickstarts` repository on GitHub, at this address:

```
https://github.com/anthropics/claude-quickstarts/tree/main/computer-use-demo
```